A developer inherits a recipe-scaling app whose backend still calls Claude Opus 4.5. Every request succeeds, so she wonders whether she can leave the model choice alone for another year. She cannot. Claude Opus 4.5, released on November 24, 2025, has been deprecated since November 23, 2026. Deprecated means that the model is still functional but no longer recommended, which explains why nothing has broken yet. Its retirement date is January 22, 2027, so her switch has to happen before then.

The recommended replacement is Claude Opus 5.6, the current Opus model. Anthropic's Claude Opus 5.6 migration guide describes what changes when moving from Claude Opus 4.5, and the model deprecations page lists lifecycle status and retirement commitments for every Claude model.